State objects for client-side fallback are meant to be kept separate per client. The state records which model answered in a conversation, and client-side fallback is the beta Claude Platform SDK middleware that retries a refused request on a list of models. When a state has been shared with a middleware whose fallback list is longer, the SDK reports that the state's index is out of bounds. Giving each client its own state fixes the error.